A bioinformatics researcher running Claude Code in WSL2 gave Claude's commands permission to write to a new folder, yet the writes still fail with `Read-only file system`. Her `~/.claude/settings.json` looks right:

```json
{
  "sandbox": {
    "filesystem": {
      "allowWrite": ["/tmp/build"]
    }
  }
}
```

The trouble is that she never created `/tmp/build`. The `sandbox.filesystem.allowWrite` setting belongs to Claude Code's Bash sandboxing and names extra folders that sandboxed commands may write to. On Linux and WSL2, each folder must be created before it is added to that list; otherwise writes there fail with `Read-only file system`. The order is to create the folder first and add it second. Any folder she allows should also stay off her `$PATH` and away from shell startup files such as `~/.bashrc`.